**I'm scripting the teardown of a Claude Enterprise MCP tunnel across staging and prod installs. Which parts loop, and what should be variables?**

Two steps loop over every install: stopping the tunnel stack and deleting the stored credentials. Each pass needs that install's own cluster context, name and directory, so those three are your variables.

For Helm, the standard commands assume `values.yaml` and the name `mcp-tunnel`. An install that was given another install name uses that name in place of `mcp-tunnel` in each of its steps and commands, so parameterize a line like this one:

```bash
kubectl -n mcp-tunnel scale deployment/mcp-tunnel --replicas=0
```

For Docker Compose, change into the install's deployment directory before running the commands.